**Is omitting `version` safer than writing `"latest"` for an Agent Skill?**

No, the two behave identically. For an entry in `container["skills"]` on a Claude Messages API request, both a missing `version` and `"version": "latest"` resolve to the newest version of that Skill.

During development this is handy, because each upload is picked up automatically as you iterate. In production it's a risk: a version uploaded by anyone in the workspace immediately changes what your production agents run, with no change on your side. To prevent that, set `version` to a specific version ID such as `"skver_01AbCdEfGhIjKlMnOpQrStUv"`, and save `"latest"` for active development.